At a game studio, a producer asks Tomasz whether the art team's Slack channel has its own saved choice for how Claude joins conversations, or whether the channel has stored nothing yet.

The Anthropic Terraform provider reports this for Claude Tag channels in the `anthropic_beta_claude_tag_slack_channel` data source. `sources.reply_mode` names the settings level the reply mode comes from. It names the channel when the channel stores a reply mode. With `include_inherited=true` and no stored mode, it is `default`. Only a channel stores a reply mode, and no settings level passes one on. A channel that stores none has Claude follow the reply mode chosen in Slack, if one was chosen, and otherwise `automatic`.

```hcl
data "anthropic_beta_claude_tag_slack_channel" "art" {
  id                = var.channel_id
  include_inherited = true
}

output "reply_mode_origin" {
  value = data.anthropic_beta_claude_tag_slack_channel.art.sources.reply_mode
}
```